**Advisor tool: Fable and Mythos models on Google Cloud (Anthropic managed)**

The advisor tool, which lets an executor model ask a higher-intelligence advisor model for guidance mid-generation, supports six Fable and Mythos models in its Messages API beta on Claude Models on Google Cloud (Anthropic managed). They are Claude Fable 5.2, Claude Mythos 5.2, Claude Fable 5.1, Claude Mythos 5.1, Claude Fable 5 and Claude Mythos 5. Claude Mythos Preview is absent from this platform's list.